**I'm new to mods and want to draw a little game board in a Claude Code pane. I was going to nest a `Box` per square. Is that the way?**

Use one `Raster` element instead of a `Box` for each cell. A `Raster` is a grid of colored cells, and it's the element meant for a heat map, a sparkline, or a game board in the terminal.

It exists only in the terminal, though. Other apps have no `Raster`, so your `ui.render` hook should check `e.surface` and draw text there:

```javascript
const { Box, Text, Raster } = $.ui.resolve(e)
if (e.surface !== 'terminal') {
  return Text({ children: ['The heat map needs the terminal.'] })
}
```

Past that check, return the tree that holds your `Raster`. Change the message to suit your board.